An online furniture store uses one Claude model for shopper chat and another for an overnight batch job that writes product descriptions. Its developer divided total spending by total tokens and got a single price that describes neither workload.

Rates have to be derived group by group. In the Usage and Cost Analytics API, both `GET /v1/organizations/analytics/cost` and `GET /v1/organizations/analytics/usage` are read with the same groupings over the same range, starting with `model` and `service_tier`. The cost read also adds `token_type`, whose values name the matching usage fields:

```
GET /v1/organizations/analytics/usage?group_by[]=model&group_by[]=service_tier
GET /v1/organizations/analytics/cost?group_by[]=model&group_by[]=service_tier&group_by[]=token_type
```

The date parameters are left out here. Where prices differ by `context_window`, `speed` or `inference_geo`, those dimensions are added to both reads too. Each cost amount, in cents, is then divided by the token count in its matching group, and rows in the `priority` tier are dropped because their token cost reads zero.